Beatriz is drafting rules for AI use at a senior services nonprofit on a Claude Team plan. Her outline has ballooned, with fresh rules for every spreadsheet, meeting note and survey export that staff might hand to Claude.

She can cut much of it. On Team and Enterprise plans, Claude works with data the organization already has, the spreadsheets, documents and notes staff handle every day, and most of that information is already covered by existing rules. What's new is the conversation history: what staff asked and what Claude answered. Claude Academy's nonprofit tutorial on data handling and AI use policy directs attention there, asking whether that history is used to train models, who can see it, how long it's kept and where, and what changes when other tools are connected. Those questions give Beatriz a tighter outline.